**Using AWS credentials to retrieve file metadata from Claude**

A team holding an AWS access key ID, secret access key and session token, plus a region and a workspace ID, can list its files with those values. The region appears twice, once in the hostname and once in the SigV4 signing string `aws:amz:$AWS_REGION:aws-external-anthropic`. The workspace is named in the `anthropic-workspace-id` header. This is the List Files request on Claude Platform on AWS:

```bash
curl https://aws-external-anthropic.$AWS_REGION.api.aws/v1/files \
    -H 'anthropic-version: 2026-10-21' \
    --aws-sigv4 "aws:amz:$AWS_REGION:aws-external-anthropic" \
    --user "$AWS_ACCESS_KEY_ID:$AWS_SECRET_ACCESS_KEY" \
    -H "x-amz-security-token: $AWS_SESSION_TOKEN" \
    -H "anthropic-workspace-id: $ANTHROPIC_AWS_WORKSPACE_ID"
```